Context from one client's matter must not leak into another, and Anthropic's corporate-legal plugin (claude-for-legal repository) addresses this with a default rule. Under the matter-workspace skill's instructions, any skill operating inside one matter is barred from reading the files in every other matter's folder under `matters/`. Providing that confidentiality protection is the reason the controlling setting exists. The rule applies whenever the `Cross-matter context:` flag in the practice-level CLAUDE.md is `off`, which is how it starts out.